Elena wrote a small command-line tool that assembles a Claude Code plugin for her design-system team. It prints a friendly "Building…" line, starts copying files in the background, and then prints the folder's location. Claude Code rejects the install.

Her marketplace entry uses a `command` plugin source, where Claude Code runs a shell command to learn where the plugin is, and that command has a strict contract. It must print exactly one line on stdout, the absolute path of the plugin directory, and exit 0 within `timeout` seconds (60 by default). The directory must hold the complete plugin by the time the command exits. The path is allowed to differ from one run to the next.

The install or update fails on a non-zero exit, a run longer than `timeout`, or any output other than one absolute path. Elena removes the progress line from stdout and makes the tool finish copying before exiting.